`[DENIAL_REASONS]` is the single placeholder specific to denial letter templates in the Prior Authorization Review skill, a Claude Code skill in the anthropics/healthcare repository. When a denial letter is generated from a custom template, the token is replaced with a formatted list of specific denial reasons with explanations. It is used alongside the placeholders common to all letters, such as `[MEMBER_NAME]` and `[POLICY_ID]`.